Lena is building a dashboard card that displays a single Claude Tag network rule, and she needs to know what data arrives before she lays out the columns.

The Claude API's beta Get Bundle Domain endpoint (`GET /v1/organizations/claude_tag/bundles/{bundle_id}/domains/{domain_id}`) returns a `BetaClaudeTagBundleDomain` object, which represents a Bundle Domain: a rule that allows or blocks requests in the sessions that can use the Bundle. Its example 200 response has eight top-level fields: `id`, `action`, `bundle_id`, `created_at`, `match`, `read_only`, `type` and `updated_at`.

In that example, `type` is `"bundle_domain"`, `id` starts with `apr_`, `bundle_id` starts with `capp_`, `read_only` is `false`, and both timestamps read `"2026-12-01T17:00:00Z"`. The fields `action` and `match` are nested objects, so Lena's card reads into them instead of printing them as plain values.